**Identifying subagents and tool uses in Claude Code hooks**

Hook authors received more identifying data in two Claude Code releases three days apart. On November 15, 2025, version 2.0.42 supplied an agent identifier and an agent transcript path to `SubagentStop` hooks, under the names `agent_id` and `agent_transcript_path`. On November 18, 2025, version 2.0.43 put an identifier for the tool use, `tool_use_id`, on the `PreToolUseHookInput` and `PostToolUseHookInput` types. A hook event for the start of a subagent came with it, called `SubagentStart`.